An apology, an exact refund amount, an expected arrival time and a thank-you make up the brief email drafted for a customer whose product arrived damaged in a worked example from Anthropic's Small Business plugin. One line of the invented sample reads: "You should see it back on your original payment method within 3–5 business days." The email covers a full refund and carries the owner's name as its signature. It is the sample reply in the refund-request example of the ticket-deflector skill.